One new engineer starts on Monday and needs access to the company's Claude Console organization. Rafael, the Admin, has no wish to make the whole email domain searchable for a single person.

He can add the engineer directly. A Console Admin does this from the Members page at platform.claude.com/settings/members.

This route is an alternative to organization discovery, the feature that lets people find and join a Console organization themselves when they sign up with a business email address. Discovery requires an Admin to toggle Discoverable on for a domain on the Security page, and the person then asks to join. On the Members page the Admin starts the process for a specific person. An email invitation from an Admin or an existing member is a further way to join.